**Does `ant auth login` always change which Anthropic profile is active?** *I thought signing in reset it every time.*

Not always. The `ant` CLI records the active profile in a one-line file, `<config_dir>/active_config`. `ant auth login` writes that file when it names a profile or when the file doesn't exist yet. `ant profile activate <name>` writes it as well.

The file matters only when `ANTHROPIC_PROFILE` is unset, because the active profile name resolves like this:

1. `$ANTHROPIC_PROFILE`
2. The contents of `<config_dir>/active_config`
3. The literal name `default`

With no variable and no file, then, the Claude SDK looks for a profile named `default`.